# Design note: the credential each Claude for M365 sign-in leaves on a device

Claude for M365 holds credentials in two on-device stores. Local storage has the credential that the add-in presents to the model endpoint the administrator configured, together with the Microsoft Entra ID tokens that Microsoft's sign-in library keeps for the add-in, such as the one Claude for Outlook uses for Microsoft Graph. The `claude-mcp-gateways` store has an access token for every connector that the deployment configures and the user has authorized, plus a refresh token if the connector issues one.

The model credential varies with the sign-in method.

| Sign-in method | What is stored |
| - | - |
| Claude account | An access token, and a refresh token for obtaining a new access token |
| Vertex AI | A Google refresh token scoped to `cloud-platform`, and the configured OAuth client ID and client secret |
| Amazon Bedrock | The user's Entra ID token and sign-in name, and short-lived AWS credentials |
| Foundry through Microsoft Entra ID | A short-lived Entra ID access token for the resource named by the manifest's Entra scope |
| Microsoft sign-in managed from the Enterprise Admin Console | A short-lived Entra ID token for the gateway or Foundry resource; Microsoft's library holds this sign-in's tokens only in memory |
| Gateway token or API key set by the administrator | The token or key, held until the administrator changes it |

The Bedrock, Foundry, and managed Microsoft credentials are renewed by the add-in automatically.

A gateway token supplied by a bootstrap endpoint follows a different cycle from a fixed one. The add-in fetches it again on three occasions: on every load, shortly before an expiry if the endpoint declares one, and after the gateway rejects a request as unauthorized. If the pre-expiry fetch fails, the add-in keeps trying at growing intervals.